# Helm-specific failures in a Claude Enterprise MCP tunnel install

An MCP tunnel in Claude Enterprise can run on Kubernetes from a Helm chart. The stack includes a tunnel client, which connects to Anthropic's tunnel endpoints, and a proxy, which passes requests to your MCP servers. For research preview tunnels, this guidance holds only on release 3.0.0 or later.

**Before anything deploys.** The Helm command identifies the chart by a version and a digest. Helm can stop with `chart reference digest mismatch`, and the error shows the digest that the registry holds. That value is unsafe to adopt, since it can belong to a chart that was replaced. Check the chart version and the digest in your command against your own records or the MCP tunnel releases list. When both turn out to be right, contact your Anthropic account team. A change that can't wait can still go out: delete `:<chart-version>` from the chart address and leave in place the digest that you verified.

**When a pod starts.** Proxy errors go to the proxy's log, but a new pod on Helm writes its startup errors to its `check` container. A setting that you edit in response still has to be applied.

**While the pod runs.** The proxy warning `connection from a non-loopback address` means, on Helm, that something other than the pod's own tunnel client connected to the proxy. Two things need checking. The first is that `networkPolicy.ingress.enabled` is `true`:

```yaml
networkPolicy:
  ingress:
    enabled: true
```

The second is that the cluster's network plugin actually enforces NetworkPolicy. The same warning means something different on Docker Compose, where it appears for each request and is expected when `peer_addr` is the `tunnel-client` container's address.